**Finding exact MCP release deadlines**

Anyone who needs the precise date of a Model Context Protocol (MCP) freeze, SDK beta or specification release should look at the published calendar for that release cycle. The process itself describes milestones only as month offsets, such as next-cycle planning starting 2 months before the current release, so that the stages can be compared at a glance. This split between month-based milestones and a calendar of exact deadlines is defined by SEP-3398 (Release Cycle Updates), accepted 2026-10-14.